A librarian building a catalogue export from Notion notices that two API responses both contain a field listing her columns, yet one describes how the columns are set up and the other holds a particular book's details.

The notion-api skill in Anthropic's claude-tag-plugins repository separates the two. A data source owns a database's schema and rows, and its `properties` maps each property name to `{id, type, <type>: {config}}`. A page, such as one row, has `properties` that maps each name to `{id, type, <type>: <value>}`. The outer shape matches, but the key named after the type holds configuration in the first case and a value in the second.

She reads the schema with `GET /data_sources/{id}` and a row with `GET /pages/{id}`. Query filters are keyed by property name and type, so the schema supplies what each filter needs.